**Claude plugin: what it packages**

A Claude plugin is the package that developers build for people who use Claude. It can hold any combination of these pieces: an MCP connector that gives Claude access to the developer's product, skills that teach Claude the developer's workflows, commands, agents, and interactive UI on the connector. No particular mix is required. A plugin that contains nothing but a connector is complete, and so is one that contains nothing but skills.